**Q: Inventory time: we use Claude Code, claude.ai and one Claude Agent SDK service. Which need preserved-thinking changes?**

At most the SDK service. Preserved thinking, on models such as Claude Fable 5.2, invalidates earlier `thinking` blocks when the system prompt, tools or prior messages change. When Claude Code, claude.ai or Claude Managed Agents manages the conversation history, there is nothing to migrate.

The Claude Agent SDK is exempt on two conditions together: it manages the history, and the system prompt you give it stays the same. If your service changes that prompt, or manages the history itself, it is in scope and needs the same review as any Claude API integration.